Jonas builds a notes tool for a small research group and wants to put a star beside conversations that someone named by hand. His rule is "star it if the title field has a value," and it marks conversations that nobody remembers naming.

The field that he checks is `customTitle` on `SDKSessionInfo`, the session metadata type in the TypeScript Agent SDK. It holds the session's custom title when one is set, for example with `--name`, with `/rename`, through a hook's `sessionTitle` output, or by calling `renameSession()`. When no custom title exists, it holds the AI-generated session title, if the session has one. Its type is `string | undefined`.

A value in `customTitle` therefore doesn't prove that a person chose it. Jonas drops the star and uses the field as a label:

```typescript
import { listSessions } from "@anthropic-ai/claude-agent-sdk";

for (const s of await listSessions()) {
  console.log(s.customTitle ?? s.summary);
}
```